Real-time transaction monitoring, as Anthropic's financial services guide to building autonomous AI agents describes it, uses Claude in Bedrock to process millions of transactions per second with sub-100ms response times. The architecture pairs Bedrock's streaming inference with Amazon Kinesis Data Streams. Together they analyze three things instantly: transaction patterns, merchant profiles and customer behavior. The guide presents this as part of its fraud detection and prevention use case.